# Practice incident review: the approval loop that approved everything

This hypothetical case involves a bookkeeping agent on Claude Managed Agents (beta). It has two custom tools, which the team's application runs: `categorize_expense` and `send_transfer`.

**Sequence of events.** Both tools began on the custom tool default, `always_allow`, so every call went to the application without a check. The team switched both to `always_ask`, the policy that holds a call for approval. Weekend sessions then stalled, because a paused session waits indefinitely. An engineer added a loop that allowed every paused call, and a wrong transfer went out.

**Finding 1: the loop cancelled the policy.** A client that allows each call without showing it to a person is equivalent to `always_allow`. An unattended session does need a client, but its job is to answer paused calls after review or to interrupt the session.

**Finding 2: the transfer tool needed a person.** Any tool for payments, withdrawals, transfers or payouts belongs on `always_ask`, never `always_allow` or `auto`, with a person approving each call. Since `send_transfer` is a custom tool, the application must not execute a call before that approval exists.

**Finding 3: the other tool was over-restricted.** Categories can be changed back, and no relayed end-user text reached this agent, so `categorize_expense` suited `auto`. Under `auto` the server allows, denies or pauses each call, which fits runs too long for a person to approve everything. It is not a human checkpoint.

**Actions.**
- Remove the loop and show paused calls to a reviewer.
- Run only custom tool calls that were allowed.
- Support `auto` with limited networking, a narrowly permissioned key, a budget and an alert on idle sessions.

With async tools, one call awaiting approval would not stop the agent's other work.